**I assumed the EFS "maintenance" role is the one that wipes retained data for good. Correct?**

No, that's a different role. In the Enterprise Frontier Safeguards (EFS) Terraform setup for Amazon S3, maintenance can only soft-delete objects under `slab/`, `media/` and `slab-manifest/`; it never removes an object version.

Among the roles for retained data, permanent deletion of versions belongs to media-erasure. It lists `media/` and deletes object versions there, and does nothing else.

When you map permissions to folders, remember that the role descriptions name folders at the top of the bucket, but every grant and rule for retained data applies under `safeguards-data/` as well. So media-erasure's grant also covers `safeguards-data/media/`.